"Experimentation and evaluation" are the basis of what Mike Krieger called his "favorite kind of partnership." Krieger, named as Anthropic's Chief Product Officer in Anthropic's case study on Intercom, was speaking about his company's relationship with that customer service platform. The link runs in both directions, since the customer service AI agent that Anthropic selected for its own use is Fin, which Intercom builds on Claude.